**I'm new to Anthropic's email-agent demo and just poking around. If I type something like "Show me emails from my boss last month", is that the sort of request meant for the inbox-searcher subagent?**

Yes, that exact sentence is one of four sample requests that email-agent/agent/CLAUDE.MD, in the anthropics/claude-agent-sdk-demos repository, gives for inbox-searcher, the demo's email search specialist. The other three are "Find all invoices from Q4", "Search for emails about the project deadline" and "Find all unread emails with attachments". Between them, the samples cover a type of email within a period, a sender with a date range, a topic, and a combination of unread status and attachments.